**Our board often goes into executive session, and now and then a director has a conflict. Does the minutes skill prompt me about either of those?**

It prompts you about both. The board-minutes skill in Anthropic's corporate-legal plugin (GitHub repository anthropics/claude-for-legal) follows its draft with a review checklist to verify before circulating, and two of the items are questions on these points:

```
□ Any executive sessions held? (Add separate executive session note if so)
□ Any conflicts of interest disclosed? (Director recusal to note if applicable)
```

If an executive session took place, a separate executive session note should be added. When a conflict of interest was disclosed, the director's recusal is noted if one applies.